A developer of a video subtitle batch service sees the agent's turn stop on an error and assumes all work is over. Much later the thread still shows as active, and its runtime has kept growing.

The service uses Claude Managed Agents (beta) with async tools, where the agent starts scripts that make its tool calls. A stop is something that halts a turn, such as a refusal, a `billing_error`, or the budget. After most stops, the agent's scripts remain open. They keep going with no time limit, and the thread stays `running` while they work, which is why runtime accrues.

To end those scripts, interrupt the agent. The server then closes their open calls too. At the budget, the server ends some scripts itself. Code that handles the other stops should decide whether to let the scripts finish or to send an interrupt.